# A store owner's questions about Shop Pay in Claude Duet

*My Shopify connector is already set up. Can Claude Duet now buy things for me?*

Not through that connection. The Shopify connector is for work inside your Shopify store, such as managing products and orders. Paying for purchases is the job of Shop Pay, Shopify's wallet, which has its own separate connection. Each works without the other. Shop Pay is offered only in Claude Duet, a research preview for Pro and Max plans in the US.

*How do I add it?*

Open Claude Duet and select your avatar. Pick the option to connect payments and choose Shop Pay; on mobile, the recommended connectors list is another route. The last step is signing in to your Shop Pay account and approving access.

*A charge doesn't look familiar. Whom should I ask?*

Shop support is the contact for charges and for anything about your Shop Pay account.

*What if the trouble is with Claude Duet and not with the wallet?*

Say so in the chat. When you tell Claude Duet what happened, it forwards the report to Anthropic's team.

*Can I remove the wallet later?*

Yes. Select your Claude Duet avatar, go to payments, choose Shop Pay, and select "Disconnect".